`text-embedding-005` is the embedding model that the Claude Academy course on Claude with Google Cloud's Vertex AI uses to generate embeddings on Vertex AI. An embedding model turns text into a list of numbers representing its meaning. The course relies on this specialized model because Claude can't generate embeddings directly, and the embeddings it returns form the foundation for semantic search in a RAG (retrieval-augmented generation) system.